**Content a customer keeps in a redacted 8D**

Sanding off everything uncomfortable yields a document "that says nothing and satisfies no one". To prevent that, a redacted 8D report still gives the customer the dates, the corrective and preventive actions, and the root cause along with its confidence. It also retains the violated requirement, the measured condition that was found, the quantity affected, and containment at the locations touching that customer. The rule behind this list, that redacting differs from summarising, is set by root-cause-capa, a skill in Anthropic's Claude for Manufacturing plugin.